**Can web search use an allowlist and a blocklist together?**

*For my Managed Agents agent I planned to allow a few sites in web search and block a few others in the same config. Will that work?*

It won't, because the web_search config accepts `allowed_domains` or `blocked_domains` but not both. With `allowed_domains`, search returns only results whose host is a listed domain or a subdomain of one. With `blocked_domains`, results from those hosts are never returned. Choose one and set it on the `web_search` entry of the built-in toolset:

```json
{
  "type": "agent_toolset_20260401",
  "configs": [
    {"name": "web_search", "allowed_domains": ["docs.example.com"]}
  ]
}
```

This object belongs in the `tools` array of the Claude API's Create Agent request, `POST /v1/agents`. The endpoint is in beta, so include `managed-agents-2026-04-01` in the `anthropic-beta` header.